`include_archived` is the option on the dream list call that adds archived dreams to the response when it is set to `true`. The Java and PHP SDKs spell it `includeArchived`, and the C# and Go SDKs spell it `IncludeArchived`. Without it, a list of dreams in Claude Managed Agents leaves archived ones out, although each of them can still be read by ID. A dream is a research-preview job on the Claude API that reorganizes a memory store using past sessions.